**The Redocly plugin for Claude: an overview**

Among the plugins listed in the Claude marketplace on claude.com is Redocly, which is meant for writing, linting and documenting APIs with Redocly. Linting means checking files against a set of rules. The plugin has two kinds of parts. Its skills cover Redocly CLI, lint rules and Redocly docs projects, and each skill's description states the situations in which it applies. It also offers live search across the Redocly documentation through the Redocly MCP server.

The package consists of one connector and seven skills. The connector is named Redocly and connects to redocly.com. The skills are:

- `recheck-config`
- `recheck-lint`
- `redocly`
- `redocly-api-docs`
- `redocly-authoring`
- `redocly-cli`
- `redocly-lint-rules`

Two of them have names that are easy to confuse. The skill called simply `redocly` concerns documentation as a whole: it sets up, writes, previews and publishes documentation with Redocly, and it also works on Redocly projects that already exist. It applies when a user wants, for example, to set up Redocly in a repository, create a docs site or document an API.

The `redocly-cli` skill concerns the command-line tool, Redocly CLI. Its scope is OpenAPI, AsyncAPI, Arazzo and Overlay descriptions, along with Markdown docs. A user who wants to lint an API description, bundle it, split it or join it falls within this skill, and so does a user who wants to apply decorators or overlays. A request to create a docs site therefore points to `redocly`, while a request to split an OpenAPI description points to `redocly-cli`.